Hana writes plugins for a museum's cataloguing staff. She shares a set of prompts between two projects through a symbolic link, pulls a helper in as a Git submodule, and stores one data file with Git LFS, which leaves only a pointer file in the repository.

The Claude plugin directory expects regular files and folders for everything a plugin loads. Symbolic links, Git submodules, and Git LFS pointer files don't qualify. The result in the developer portal's validation depends on where the entry is: if the plugin loads it, the finding blocks submission, and anywhere else it is only a warning, which Hana can submit without fixing.

Her plugin loads the prompts, the helper, and the data file, so she replaces all three with real committed copies inside the plugin folder, pushes the commit, and selects **Re-validate**.